**Q: My manager wants something we can do right away, not only a long-range plan. I believe the brief from `/competitive-brief` includes short-term items as well. Is that correct?**

Yes. The competitive-brief skill, in the marketing plugin of Anthropic's knowledge-work-plugins repository, ends its seven-part brief structure with Recommended Actions, which calls for 3-5 specific, actionable recommendations based on the analysis. Two kinds are named. Quick wins are "things you can act on this week," which is the short-term material your manager is asking for. Strategic moves are "longer-term positioning or content investments." Recommended Actions comes after the Messaging Comparison Matrix, Content Gap Analysis, Opportunities and Threats.